**Why an abandoned async tool call needs an ending**

Async tools on the Claude Messages API let an application answer a slow tool call right away with a `tool_result` whose `status` is `"running"`, and then send the outcome later in a second `tool_result` for the same call. The feature needs no beta header of its own. Because the API reads a call's state only from the conversation, it has no rule that a running call must ever finish.

That freedom has a cost. Suppose the user cancels a coding task, or the process shuts down, while a test run is in progress. When the application sends the same conversation again the next day, the newest result for that call still reads `running`. Claude might then wait for output that will never come.

The remedy is to close the call with a `failed` result whenever you stop working on the conversation. The exception is a call whose real outcome you can still deliver. In that case, send the real outcome.

A `failed` result is a message to Claude and nothing more. It says that the call is over, but the test process or remote job keeps going until your own code stops it.

Closing a call does not have to cost a request. If you have stopped work on the conversation, store the `failed` result in `messages`, and it applies whenever the conversation is next sent. If the conversation is still active and you want to end just one call, include the result in your next request.